**What skills does "AI Fluency for Scientists" on Claude Academy actually teach?**

The course, which is in beta, names three things you should be able to do by the end. First, you can get help analyzing sensitive data while keeping the data itself unshared. Second, you can ask for answers that you are able to check, meaning the code, the assumptions and the sources are all shown. Third, you can hand off an entire workflow and then test whether the result deserves your trust. It is aimed at life scientists, and most of its lessons are exercises done in Claude.